Tomasz is building a desktop client that talks to a Model Context Protocol (MCP) server. A tool call came back asking for more details from the user instead of an answer. He has shown a form and collected the reply, but he cannot find where to send it.

The result he received is an `InputRequiredResult`, part of Multi Round-Trip Requests (MRTR) on the Streamable HTTP transport, revision 2026-07-28. A client on this transport must not POST JSON-RPC responses, so the reply goes back inside a retry of the original request.

The specification's example runs as follows:

1. The client POSTs `tools/call` with id 1.
2. The server returns `InputRequiredResult` with `inputRequests`.
3. The client gathers the requested input.
4. The client POSTs `tools/call` again with id 2, carrying the original params plus the matching `inputResponses`.
5. The server returns the final result.